A backend developer moved his staging environment to an ARM server and tried to set up Claude Code there. The program stops at once with `Illegal instruction`, which signals that the native binary uses CPU instructions the processor doesn't support. One of the two possible causes is an architecture mismatch: the Claude Code installer downloaded the wrong binary, such as an x86 build on an ARM machine.

To check, he asks the system what architecture it has. On macOS or Linux:

```bash
uname -m
```

In PowerShell:

```powershell
$env:PROCESSOR_ARCHITECTURE
```

If the answer differs from the architecture of the binary he received, he should file a GitHub issue at github.com/anthropics/claude-code/issues and paste in the output. Switching to an alternative install method won't fix the mismatch, because it downloads the same native binary. The other possible cause, on x64 Linux, is a processor or virtual machine without SSE4.2.